**Q: Can I change how Claude Code itself behaves, or am I stuck with what ships?**

You can change it. Anthropic announced in its changelog that mods are now available in Claude Code, and their purpose is to let users change how Claude Code behaves. A mod is a small TypeScript function attached to something Claude Code does, such as calling a tool. The function runs before that action, after it, or in its place. The changelog entry carries the title "You can now customize what Claude Code does with mods," and Anthropic lists it under the Plugins feature and the Engineering department.